# Worked example: reading `claude_artifact_commented` records

A reviewer from another organization is invited by email to a published Claude artifact and accepts commenter access. She adds a comment that starts a thread, and later the artifact's owner resolves it. Both actions are recorded as `claude_artifact_commented` activities (the `ClaudeArtifactCommented` object), a type returned by the Claude API's `GET /v1/compliance/activities` endpoint. This type covers comment activity on a published artifact, such as a comment being added, a thread's resolved state changing, or a thread being deleted.

**First record: the new thread.** The `actor` is the reviewer, since the actor is the user who performed the action. `actor_outside_organization` is true, because she belongs to a different organization than the artifact's owner organization. The same would apply to an invitee who accepted editor access. On older events the field is absent, which should be read as false. The record concerns a specific new comment, so `claude_artifact_comment_id` is present. What she wrote is not in the record: comment text is stored with the artifact.

**Second record: the resolve.** Here the owner is the `actor`. Resolving is a thread-level action performed without a comment, so `claude_artifact_comment_id` is absent. The optional `claude_artifact_comment_thread_id` is the field that identifies the thread.

**Telling the records apart.** The `comment_action` field names the action, here "create_thread" and "resolve". It takes one of 15 values:

- "activate_thread"
- "asked_resolve"
- "create_thread"
- "deactivate_thread"
- "delete_comment"
- "delete_thread"
- "edit_comment"
- "move_thread"
- "reopen"
- "reply"
- "resolve"
- "send_to_claude"
- "session_resolve"
- "unsend_to_claude"
- "unspecified"